Omar, a data engineer, is porting a colleague's TypeScript token logger to Python for a pipeline agent. He translated the lines literally, kept the double `message.message` lookup, and can't get the token counts out.

The Python Claude Agent SDK lays these fields out differently. Its `AssistantMessage` dataclass exposes per-step data directly, without the nested object that TypeScript uses. Token counts are in `message.usage` and the ID is in `message.message_id`:

```python
# message is an AssistantMessage
step_id = message.message_id
step_usage = message.usage
```

The data is the same as what TypeScript offers at `message.message.id` and `message.message.usage`, since both SDKs share a cost model and granularity. A step is one request/response cycle within a `query()` call. Omar should deduplicate on `message.message_id`, because messages from a turn where Claude uses multiple tools share one ID.